Progress updates, which the Claude API returns in thinking blocks of their own (a block holds either reasoning or one progress update), stream as usual on Claude Opus 5.6 and Claude Sonnet 5.6. They aren't subject to the wait that these models impose on thinking summaries, where a block's summary arrives only after that block's reasoning ends. The wait covers the summary, and the remainder of the response streams in the ordinary way.